Priya leads a platform team that is about to build its internal tool integrations on the Model Context Protocol (MCP). Her director asks a pointed question: who steers this standard, and can outsiders see how choices get made?

She can answer that MCP follows a formal governance model, meaning a written structure for how the project is organized and how it reaches decisions. The model has two stated aims. One is transparent decision-making, and the other is community participation. In practice, the project defines roles running from Contributors up to Lead Maintainers, and it requires that decisions and their supporting discussions be recorded and made available on the maintainers' shared Discord server. Priya's engineers can take part as Contributors by filing issues, opening pull requests and joining discussions. She sends her director the description at https://modelcontextprotocol.io/community/governance.